**Raw XML access in the docx skill**

Raw XML access, in the docx skill of Anthropic's claude-agent-sdk-demos repository, means unpacking a Word document and reading its XML directly. The skill says this is needed for five things: comments, complex formatting, document structure, embedded media and metadata. Claude unpacks the file with the following script, which takes the Office file and an output directory, and then reads the XML contents:

```bash
python ooxml/scripts/unpack.py <office_file> <output_directory>
```